Lead Maintainer is a founding role in the Model Context Protocol (MCP) project. Only the founders and their successors can hold it. The role carries administrative rights on all repositories and on the project's infrastructure. Its authority relative to the other roles on the MCP Contributor Ladder is set out in the project's Governance document.